# Tools inside a local session under the HIPAA configuration

On a HIPAA-ready Claude Enterprise plan, the HIPAA configuration is an organization setting that brings Claude Code (local mode) and Cowork (local mode) under the organization's Business Associate Agreement (BAA) with Anthropic. Local mode means a session on a member's own computer: Claude Code in the terminal, Claude Code in the Code tab of Claude Desktop, or Cowork in Claude Desktop. Protected health information (PHI) may be processed only with features that the BAA covers.

Web access splits in two. Web search is covered in both products. Claude Code has it right away, whereas Cowork has it only after an Owner turns on **Web search** in **Organization settings > Capabilities**. Web fetch, in which Claude retrieves a URL, is not available.

Several other tools are also switched off, with no setting that restores them. These are computer use (Claude controlling the screen), screenshot capture into Cowork, developer mode in Claude Desktop, and the built-in browser in Cowork and the Code tab. The Preview pane in the Code tab is a partial exception, because it still opens local development servers.

A third group is covered and needs no setting of its own. Voice dictation, transcription, voice mode and read-aloud belong to it, and so do scheduled tasks in Cowork and the Code tab, which run on the member's computer. Features inside Cowork or the Code tab become usable once an Owner has turned on that surface.

Memory is in the same group. Auto memory in Claude Code and project memory in Cowork are available and covered. What they store remains on the member's computer until someone deletes it, and it isn't synced to the member's account.